Catching exceptions covers only one of the two ways a failed Claude API structured output shows up in the Python and TypeScript SDKs. Truncated JSON does raise an error. A response with nothing in `content` yields a null `parsed_output` instead, so code that uses the result without testing it has no data to work with. Both behaviors belong to `messages.parse()`, the SDK method that checks responses against a JSON schema.